An expired token, a role mismatch and a malformed payload all fall into one category of Zoom Meeting SDK failure on Android: the auth/signature mismatch. Trouble with SDK state, app config or package conflicts falls into a different one, the initialization error. Both groupings come from the partner-built Zoom plugin for Claude in anthropics/knowledge-work-plugins, whose Android Lifecycle Workflow lists them among four categories of failure that it calls failure domains.